# Timeline of a migration with the Claude Code Migration Kit

A Claude Code Migration Kit run moves through six steps, separated by sign-off gates.

**Step 1, create the map and the rules.** The dependency map, gap inventory and rulebook are produced.

**Before prompt 03.** The human copies `templates/settings.json`, the file of denies that ban expensive operations, to the target repo's `.claude/settings.json`. Prompts 03 and 04 check for it and stop if it is missing. In one early test run the copy was silently skipped and nothing caught it.

**Step 2, stress-test the rules.** `prompts/03-stress-test.md` runs a dual-translation bakeoff and a pilot on a handful of nasty files, with the denies live. Rule changes are the only output that survives.

**Step 3, translate everything.** With `prompts/04-translation-kickoff.md` and `scripts/queue_runner.mjs`, each unit gets an implementer, two adversarial reviewers and a fixer, fanned out over a mechanical queue. The compiler waits.

**Step 4, compile.** Under `prompts/05-survey-build.md`, one survey build grades everything. Its error list becomes a machine queue sliced by module, and fixers work it without compiler access. The settings file stays active through this step.

**Step 5, run it.** Hello world comes first, then smoke tests.

**Step 6, match behavior.** The inherited test suite is burned down, or a parity referee is built against the old code. Test denies are re-activated for the fix loops, and `prompts/06-post-parity.md` follows the gate.

**At each gate.** A workflow finishes its phase, returns the evidence and exits. The human signs off by kicking off the next phase. Because every queue is defined by what exists on disk, stopping is free and resuming is a re-invocation, not a recovery.